**Q: I built my `allowed_tools` entries from my MCP server's own name, and now I get "Tool 'mcp__X__Y' not found". Isn't the prefix supposed to be the server name?**

No, the prefix comes from your dict key. In the Claude Agent SDK for Python, MCP (Model Context Protocol) tool names follow this pattern:

```
mcp__{server_key}__{tool_name}
```

Here `server_key` is the dict key that you used in `mcp_servers={...}`, not the server's internal name. A server registered under the key `"research"` exposes tools named `mcp__research__*`, whatever the server calls itself.

The error means that the model tried to call a tool that wasn't registered. The usual cause is a name in `allowed_tools` that doesn't match the server key, so rewrite those entries with the key from `mcp_servers`.